**Q: Has anyone used outcomes in Claude Managed Agents for document review, and did it speed things up?**

A: Wisedocs has. The company built a document quality check agent on Claude Managed Agents and uses outcomes to grade each review against its internal guidelines. Outcomes is the feature in which a developer writes a rubric describing success and a separate grader evaluates the agent's output against it. According to Anthropic's May 19, 2026 announcement, Wisedocs' reviews ran 50% faster while staying aligned with the team's standards.